At the close of March, a vice president at a logistics company must show the executive team how marketing did over three months and ask for next quarter's money in the same meeting.

The Quarterly Business Review (QBR) template covers both jobs. The performance-report skill in Anthropic's marketing plugin (`/performance-report`) defines the QBR as a strategic review for leadership, with eight parts:

1. Quarter performance vs. goals
2. Year-to-date trajectory
3. Channel ROI (return on investment) analysis
4. Campaign performance summary
5. Competitive and market observations
6. Strategic recommendations for next quarter
7. Budget request and allocation plan
8. Key experiments and learnings

In this order, the vice president's funding request arrives seventh, after the results, the market observations and the recommendations, and the review ends with what the quarter's experiments taught the team.